Once an agent and an environment exist in Claude Managed Agents (beta), putting them to work means starting a session that references both by ID. The two parameter names follow different patterns: the environment's has an `_id` suffix (`environment_id`), and the agent's is simply `agent`, even though it also receives an ID. The Python SDK method that joins them is `client.beta.sessions.create`:

```python
session = client.beta.sessions.create(agent=agent.id, environment_id=environment.id, title="Quickstart session")
```